An IT director is asked to fund a shared access point to internal systems and wonders whether it is worth building for a single agent. Anthropic's article "Don't let infrastructure slow down your agent build" says that an MCP gateway, one authenticated endpoint in front of a company's MCP servers, can serve every AI tool in the company, such as Claude.ai, so the work benefits far more than one agent. Because every tool call passes through it, the gateway is also a place to record each call and its response and add them to logs and transcripts. Its role has a limit: the gateway routes calls, but the tools behind it decide how well the agent works. The article points to "Writing effective tools for agents" for detail on that.